Your usual input line has disappeared while you follow a Claude Managed Agents session in the terminal, and a question with three answers stands in its place: **Yes**, **No**, and **No, and tell the agent why**. A tool call is waiting for your approval, either because the policy is `always_ask` or because it is `auto` and the server reached no determination. Your answer is delivered as a `user.tool_confirmation` event, and any explanation you type becomes its `deny_message`. This is the **Allow tool call?** prompt of `ant beta:sessions connect`, in `ant` CLI 1.32.0 and later.